**Grepping a `Terminating` pod's logs for its session gave me no output, so I figure it belongs to someone else and I can ignore it. Right?**

That's backward for self-hosted Claude Managed Agents. Start by confirming that you read the `fetch` container, which logs the session ID:

```bash
kubectl -n cma logs cma-sandbox-x7k2p -c fetch | grep "assigned session"
```

If nothing prints, add `--previous` after `fetch` and try again:

```bash
kubectl -n cma logs cma-sandbox-x7k2p -c fetch --previous | grep "assigned session"
```

Replace `cma-sandbox-x7k2p` with your pod's name, and repeat for each `Terminating` pod. When a pod shows no ID after both attempts, treat it as your session's pod and stop it with the others.